A data engineer named Luis keeps a small plugin folder under `~/.claude/skills/`. One morning Claude Code no longer loads it. His administrator is puzzled, since the new company policy was meant to restrict only MCP servers:

```json
{
  "strictPluginOnlyCustomization": ["mcp"]
}
```

This behavior is expected. What Luis has is a skills-directory plugin, the term for plugin folders that users keep under `~/.claude/skills/` or `.claude/skills/`. Once the managed setting `strictPluginOnlyCustomization` locks any surface at all, Claude Code also stops loading these plugins. It makes no difference whether the array names `"skills"`, `"agents"`, `"hooks"`, or `"mcp"`, or whether the value is `true`. An administrator planning even a one-surface lock should expect plugin folders in both the personal and the project location to stop loading.